**Troubleshooting: errors after adding client-side fallback middleware to a Claude SDK client**

Client-side fallback (beta, Messages API only) is SDK middleware that retries a refused request on the next model in your list. If requests began to fail once you added it, compare your symptoms with these four entries.

*The SDK raises an error on a request that sets `fallbacks`.* The parameter conflicts with the middleware. Create a second client that has no middleware and send those requests from it.

*The retry fails partway through a tool runner session.* A retry can't succeed on a request that continues a message thread. The SDK's tool runner uses threads by default, so you can hit this failure without ever having asked for a thread. Check whether the failing request was continuing one.

*The retry fails on a fast mode request.* The middleware leaves `speed: "fast"` on the request when it resends it. If the model next in your list has no fast mode, the retry can fail. Confirm which of your fallback models support the setting, or remove the setting from the retry.

*The request uses Resumable Messages.* The two features don't work together. The middleware can't be combined with `resumption` turned on, and it can't be combined with the automatic resume in the SDK helpers either. Pick either resumption or the middleware for a given request.

A final refusal is not one of these errors. When every model in the list declines, the middleware hands back the last refusal and raises nothing.